**One container image, several deployments**

A trivia-question generator ships a single Python image to several EKS deployments. Its config module maps each deployment name to a set of sign-in identifiers for the Claude API, so every new deployment forces a rebuild.

With Workload Identity Federation (WIF), which exchanges the pod's projected token for an Anthropic token, those values can live in the Pod spec:

```yaml
env:
  - name: ANTHROPIC_IDENTITY_TOKEN_FILE
    value: /var/run/secrets/anthropic.com/token
  - name: ANTHROPIC_FEDERATION_RULE_ID
    value: fdrl_...
  - name: ANTHROPIC_ORGANIZATION_ID
    value: 00000000-0000-0000-0000-000000000000
  - name: ANTHROPIC_SERVICE_ACCOUNT_ID
    value: svac_...
  - name: ANTHROPIC_WORKSPACE_ID
    value: wrkspc_...
```

Once these five variables are set, a client constructed with no arguments reads them automatically, so the Anthropic Python SDK code carries no explicit credentials:

```python
import anthropic

client = anthropic.Anthropic()
```

The pod still has to mount, at the listed path, a service-account token projected with the audience `https://api.anthropic.com`.